Once you have an issuer URL and a signing key for a self-hosted Claude Managed Agents server, the matching public keys have to go online where token-checking MCP servers and gateways can fetch them. Pass both values as environment variables to the `export-issuer` subcommand of `cma-server`:

```bash
CMA_AGENT_IDENTITY__ISSUER=https://agents.example.com \
CMA_AGENT_IDENTITY__KEY_FILE=./agent-identity/signing-key.pem \
  ./cma-server export-issuer -out issuer-files
```

The keys land under `issuer-files/.well-known/`. Your web host must put `issuer-files` at the hostname's root and return `application/json` as the content type. Generating the key again and re-exporting can publish a different key, and your servers' tokens are then refused.